A fix for a vulnerability found by a hosted scan has just reached production, and the security program manager has two worries. She wants protection against the same kind of flaw in later agent-written code, and she does not want findings to live outside the tracker her company already uses.

Anthropic's AI-native SDLC playbook covers both for Claude Security, its scheduled scanning service. Once the fix is released to production, the team adds an eval for the vulnerability class to the suite from the playbook's continuous evals play. From then on, the configuration that steers the agent is tested against that class.

For the record keeping, the playbook advises exporting findings as CSV or Markdown, or using webhooks. The organization's existing tracker and audit systems then remain the system of record, where auditors already expect them.